A two-person mobile team builds the app for a regional bike-share service. Riders with a jammed dock need to reach support by text or show the problem on camera without leaving the app.

The Zoom plugin, a partner-built Claude plugin in Anthropic's knowledge-work-plugins repository, covers this in its scenario for mobile chat and video with the native Zoom Contact Center SDK. The goal is a customer mobile app that can launch chat or video and recover from interruptions. Getting to a launched session takes three steps:

1. Initialize the SDK context in app startup.
2. Build a `ZoomCCItem` for the channel, such as chat or video.
3. Initialize the service, attach delegates or listeners, and launch the UI.

The context is set up when the app starts, so that step comes before the channel item is built and before the service shows anything to the rider.